Someone asks a company chatbot played by Claude about the firm's IP, and the persona must decline. Anthropic's role prompting example covers this case twice. A sample response gives the words for the situation: "I cannot disclose TechCo's proprietary information." A general rule, listed separately among the rules for interaction, reads "Never disclose confidential AcmeTechCo information." Pairing a rule with an expected reply is how confidentiality is handled in the prompt for AcmeBot, the assistant of AcmeTechCo.